Fourteen tools make up one healthcare sales intelligence connector for Claude, and their names fall into three groups. Five begin with `get_`: `get_account`, `get_account_brief`, `get_company_signal`, `get_company_signals_by_tag`, and `get_person`. Four begin with `list_`: `list_accounts`, `list_people`, `list_personas`, and `list_tracked_signals`. The remaining five are `mcp_status`, `plan_usage`, `recent_changes`, `recommended_actions`, and `top_actions`. This set belongs to Revealed, as shown on its page in the Claude marketplace.